**Q: I copied an example skill into my Claude Code plugin. It works when I type its command, but Claude never runs it unprompted. Is it broken?**

Check the frontmatter, the block between the `---` lines at the top of the skill's `SKILL.md`. The greeting example for a first plugin includes this line:

```yaml
disable-model-invocation: true
```

In Claude Code, that setting means Claude doesn't run the skill on its own. You can still run it by typing its command, such as `/my-first-plugin:hello`. If you want Claude to run the skill on its own, remove the line. Keep it on skills that you don't want Claude starting by itself.